**Sample prompts for performance and network checks with Claude's Chrome DevTools plugin?**

The Claude marketplace listing for Chrome DevTools (chrome-devtools-mcp), a plugin that lets a coding agent control and inspect a live Chrome browser, gives three. For profiling, it suggests "Record a performance trace while I scroll the page and tell me what's slow". An audit can be requested with "Run a Lighthouse audit on this page and summarize the results". To see network traffic, the example is "List all network requests made when the dashboard loads". Each is addressed to Claude about your application running in Chrome.